**Who IP allowlisting suits**

IP allowlisting (beta) is worth considering for an organization whose requests come from fixed public IP addresses under its control. Once it is on, covered endpoints reject requests from any unlisted address, and those endpoints include the ones for agents, sessions and vaults in Claude Managed Agents (beta). On the covered Managed Agents endpoints, the check applies to API keys and to Workload Identity Federation access tokens, so a leaked key or token is much harder to use there. For Managed Agents it works only on the first-party Claude API.